**Worked example: tightening a coding agent's system prompt in Go**

A team runs a Claude Managed Agents agent, a persistent object holding a model, a system prompt and tools. They want it to write tests. Using the Anthropic Go SDK (`github.com/anthropics/anthropic-sdk-go/v2`), where Managed Agents calls live under `client.Beta`, they start from `agent`, the value that `client.Beta.Agents.New` returned.

Step one is the update. Its parameters hold the agent's present version number in `Version`, next to whatever is being changed, here `System`:

```go
updatedAgent, err := client.Beta.Agents.Update(ctx, agent.ID, anthropic.BetaAgentUpdateParams{
    Version: anthropic.Int(agent.Version),
    System:  anthropic.String("You are a helpful coding agent. Always write tests."),
})
if err != nil {
    panic(err)
}
fmt.Printf("New version: %d\n", updatedAgent.Version)
```

Two values come back, the revised agent and an error. The number printed from `updatedAgent.Version` is the new version. The old prompt was not overwritten, because each version of an agent is immutable: an update that alters the agent adds a version and leaves the existing one as it was.

Step two confirms this by walking the history:

```go
iter := client.Beta.Agents.Versions.ListAutoPaging(ctx, agent.ID, anthropic.BetaAgentVersionListParams{})
for iter.Next() {
    version := iter.Current()
    fmt.Printf("Version %d: %s\n", version.Version, version.UpdatedAt.Format(time.RFC3339))
}
if err := iter.Err(); err != nil {
    panic(err)
}
```

`ListAutoPaging` yields an iterator that covers all versions of the agent. `Next` advances it, `Current` reads the item, and `Err` is checked once the loop ends. Every item carries a `Version` number and an `UpdatedAt` timestamp, so the output has one line per version with its time in RFC 3339 format.